The Opus checkpoint prompt for the Claude API's beta advisor tool should not be added as a default. It is a system prompt block that requires an Opus executor, such as `claude-opus-4-8`, to consult the advisor model before its first state-changing action. Add it only after you have observed Opus skipping the advisor on tasks where a consult would have helped.